**Q: In self-hosted Claude Managed Agents, can one header on outgoing model calls stay constant while another changes with the session?**

Yes. `inference.headers` in the YAML settings file is a map of header name to value, and the server adds those headers to every model call. Each value is either fixed or written as `{ from: <source> }`, which the server fills in for each call.

```yaml
inference:
  headers:
    x-internal: "true"
    x-session: { from: session_id }
```

The header names here are examples of your own choosing. `session_id` supplies the ID of the session. Put quotes around every fixed value. An unquoted value that YAML doesn't read as text, such as `true` or `0042`, makes the server refuse to start.